A design studio's project lead, Tomasz, saw a friend at another company ask Claude for help inside a team channel. He wants the same for his studio's client channels, but Claude is nowhere to be found in them, and he wonders what step he has missed.

What his friend used is Claude Tag, which lets people work with Claude in channels and threads. The missing step comes before any single channel: Claude Tag must be installed in the team's workspace, and that installation is what allows it to join channels there. Tomasz should find out whether his studio's workspace has it installed. Whoever is responsible for setting Claude Tag up for others in the organization should start with the admin setup guide. Tomasz will also need access himself, since some organizations limit Claude Tag to certain roles.